**A code reviewer asked what the string `managed-agents-2026-04-01` is doing in our Claude requests, and I couldn't explain it. What is it for?**

That string is a beta header. On Claude Platform, a beta header gives a request access to experimental features and new model capabilities before they become part of the standard API. You send it to use something that is still in beta.

`managed-agents-2026-04-01` is the one required for async tools in Claude Managed Agents, which let an agent respond to messages and continue other work while a slow tool call, such as a multi-minute deploy, is still running. Async tools are in beta on the Claude API, Claude Models on Google Cloud (Anthropic managed), and Claude Platform on AWS, so your reviewer should expect the header to stay in those requests.